**When the Auto row is missing or disabled**

Lucía handles desktop support for an architecture practice that reaches Claude through its own gateway. She opens a Code session to let Claude work with fewer approval prompts for a test, but the option she needs reads `Disabled by your organization`. On another laptop it doesn't appear at all.

The option is the **Auto** permission mode in Claude Desktop, in which a safety check reviews Claude's actions and blocks those it judges risky. There are two settings to check. The first is **Allow Auto mode**, the `autoModeEnabled` key: Lucía confirms it isn't set to `false`. The second lives in the Claude Code managed settings on the device, which must not set `disableAutoMode`. She checks both on each laptop before starting her Code session again.